SciSpace for Claude builds an evidence table by adding AI-generated columns to the results of a paper search. Its Claude marketplace listing gives these examples of columns: methods used, population and sample, results, findings, limitations, datasets, research gaps and future research. Once the columns are in place, the user can compare the studies side by side.